**Blocking a build when a Claude Code plugin regresses**

A CI job that tests a Claude Code plugin needs to run unattended, give scores comparable over time, leave a result to archive and have an upper limit on cost. That means no waiting at the trust prompt (acceptable for a plugin you'd run yourself), both models pinned, a JSON result, a local report and a ceiling. The exit code then decides the build. With Claude Code v2.1.269 or later, one invocation covers it:

```bash
claude plugin eval . --trust-plugin --json results.json --threshold 0.8 --model claude-sonnet-5 --judge-model claude-haiku-4-5 --no-publish --max-cost-usd 20
```